**"A job, not a trend"**

Suppose an item shows 5.8 units per day over 7 days but 0.4 per day over 28 days, and the orders contain one sale of 40 units on the 9th. That single bulk sale inflates the rate for a week, and buying 60 days of stock at 5.8 per day yields a pallet the owner will look at for a year. The better course is to size on the 28-day rate and note the sale in case the customer returns. This illustrative example belongs to the inventory-planner skill in Anthropic's small-business plugin.